A statistician planning a reanalysis has seen the group totals for a public sequencing study, but she needs to look at the runs one by one. She also cares only about the paired-end RNA-Seq data.

For this, the nextflow-development skill in Anthropic's bio-research plugin offers the `list` subcommand of `sra_geo_fetch.py`, which lists the individual runs of an NCBI GEO study. The `--filter` option restricts the list by data type:

```bash
python scripts/sra_geo_fetch.py list <GEO_ID>

# Filter by data type
python scripts/sra_geo_fetch.py list GSE110004 --filter "RNA-Seq:PAIRED"
```

The value "RNA-Seq:PAIRED" has the same data type and layout form as the group names printed by the script's `groups` subcommand. Listing runs belongs to the sample review step of the skill's GEO/SRA guide, which ends in a decision about which subset to download when a study has multiple data types.